# Timing Questions About Managed Agents Memory Stores

A memory store (public beta in Claude Managed Agents) is a workspace-scoped collection of small text documents that persists across sessions. Several of its rules concern when something happens.

**Can a store hold content before the agent has ever run?**
Yes. Seeding is optional, and it loads reference material before any session starts. In the Python SDK the store ID is the first positional argument:

```python
client.beta.memory_stores.memories.create(
    store.id,
    path="/formatting_standards.md",
    content="All reports use GAAP formatting. Dates are ISO-8601...",
)
```

Credentials, API keys and tokens never belong in a memory, because memories are returned verbatim into later sessions.

**At what point does a store join a session?**
Only when the session is created. The store is an entry in the session's `resources[]` array, the same array that carries `file` and `github_repository` resources. `sessions.resources.add()` does not accept `memory_store`, so a session that is already running cannot gain a store.

**What happens after the agent saves a file in the store's directory?**
The write is persisted back to the store and produces a memory version, an immutable snapshot with a `memver_...` ID. An agent's write is versioned just as a `memories.update` call from your own application is.

**When do other sessions see that write on a self-hosted environment?**
After a sync. On a `self_hosted` environment the directory is a local copy, which the SDK worker downloads and then reconciles with the store on an interval. Until reconciliation runs, other sessions do not see the change, and if the local copy conflicts with the store, the store's side wins.